**Q: What can `mcp-publisher` actually do? I particularly want to check my server's metadata before anything goes live on the MCP Registry.**

The `validate` command does that: it checks `server.json`, the file holding your MCP server's metadata, without publishing it. The CLI has six commands in total:

| Command | Purpose |
| - | - |
| `init` | Create a `server.json` file template |
| `login` | Authenticate with the registry |
| `logout` | Clear saved authentication |
| `publish` | Publish `server.json` to the registry |
| `status` | Update the status of a server version |
| `validate` | Validate `server.json` without publishing |

Despite its name, `status` updates a server version's status. Each command is run as `mcp-publisher <command> [arguments]`, and `mcp-publisher <command> --help` explains it further. The MCP Registry is currently in preview.